**Q: I'm a junior and completely stuck on what to do after graduation. Can I just give Claude my details and have it pick a career for me?**

That isn't the approach Claude Academy teaches. The lesson "AI in career planning," part of the AI Fluency for Students course, has you treat an AI such as Claude as a thinking partner. It rules out two roles: a machine that makes your decisions, and a machine that turns out generic content on your behalf. So give Claude your details, but use it to research options and to reason through them with you. The choice of career stays in your hands, and whatever you say about yourself along the way should be authentic.